At least 3 evidenced voice attributes, a "We Are / We Are Not" table of 4+ rows and a tone matrix spanning at least 3 contexts are minimums that brand guidelines must meet before the user sees them. Every major section is to be filled, with Brand Personality and Content Examples included if sources support them. Confidence scores are assigned per section, all extracted elements are attributed, no PII is exposed, and open questions carry recommendations. The quality-assurance agent, defined in `agents/quality-assurance.md`, runs this check for the guideline-generation skill of Tribe AI's Brand Voice plugin for Claude Cowork.